**How MCP sampling made room for parallel tool calls**

Supporting parallel tool calls in Model Context Protocol (MCP) sampling required a backwards-incompatible change: the result of `sampling/createMessage` had to be able to carry an array of content blocks as well as a single one. Request messages got the same flexibility, which makes writing a tool loop more natural. The proposal SEP-1577 (created 2025-09-30, a historical record of the accepted design) applied these changes to `CreateMessageResult.content` and `SamplingMessage.content`.